**Blocking hook copying from the device side**

*Q: If I lock hooks down on the laptops instead of the servers, does anything else break?*

A: Yes. With `allowManagedHooksOnly` or `disableAllHooks` set to `true` in the Claude Code managed settings of each device, Claude Desktop stops copying any plugin's `hooks` directory to any SSH host. That covers every host the user connects to in an SSH remote session.

The cost shows up locally. Hooks from plugins and hooks that users wrote also stop in sessions in the Claude tab and in local Code sessions on that device. One exception differs between the keys: `allowManagedHooksOnly` exempts plugins that the managed settings themselves turn on.